**Likely-cause text on the `Prompt cache (main)` line**

In the output of Claude Code's `/usage` command, the `Prompt cache (main)` line can name the likely cause of the most recent prompt cache miss. The text appears only when Claude Code is able to identify a cause. One example reads:

```text
likely cause: tool definitions changed
```

This likely-cause text needs Claude Code v2.1.260 or later, a newer version than the v2.1.251 that the line itself requires.